A game studio's dialogue generator copies every setting from a refused request into its retry, on the theory that the two must be identical to earn credit for cached input. The Claude API returns a 400 in which `{fields}` is replaced by a list of field names:

```text
fallback_credit_token: {fields} must be omitted from the retry to redeem the token
```

The studio is using fallback credit, a beta enabled with `fallback-credit-2026-07-01`, where a refusal's token is redeemed on a retry to another model. This error means that the fallback model, the one receiving the retry, doesn't accept some settings that the refused request used.

The token is still usable. The generator should remove the fields named in the message and resend the request with the same token.